**What value does Anthropic want for `allowed_invite_domains`? I'm trying to get every item in Security posture to pass.**

Anthropic recommends no value for it, so there is nothing to match. In claude.ai Security posture, `allowed_invite_domains` is an information-only control, one of three kinds alongside automatic and manual controls.

An information-only control has no recommended value to compare against. Security posture reports it and gives it no rating, which shows up as the result Descriptive (`descriptive`). Attesting doesn't turn it into a pass either, because a descriptive control stays unrated even when attested. Your goal of passing applies to the automatic and manual controls, where `passed` is a possible result.